**Do Claude promotions work if I pay through my phone?**

*New here. My Claude subscription is billed through the app store on my Android phone. Can I apply a promotion to it? My friend on iPhone wants to know too.*

No, for both of you. Claude subscribers who pay through an App Store, whether on iOS or Android, are unable to take advantage of promotions at this time. You can move from an App Store subscription to a direct subscription by canceling and then resubscribing once your current term ends. Don't count on that switch to unlock a discount, though: Claude coupons and promotions are generally only available to users trying a paid plan for the first time, and past paid subscribers are ineligible.